**Anonymous rate limits versus a personal plan in Context7**

Two modes of access exist for Claude Code users who fetch library documentation through Upstash's Context7 plugin. In the first, no credential is set: the connection is anonymous, and the anonymous rate limits are shared. In the second, requests run under the user's own plan. Moving to the second mode is a choice, since the plugin also works without it, and what it takes is an API key created at context7.com/dashboard, the Context7 dashboard.